"Model deprecations" (https://platform.claude.com/docs/en/about-claude/model-deprecations) covers every Claude model, giving two kinds of information about each: its lifecycle status and its retirement commitment. Claude Fable 5.1 shows what these look like for a single model. Its status is Active (legacy), and its retirement is set for not sooner than September 1, 2027. The model is still available, although developers who use it should consider migrating to Claude Fable 5.2.